The long-edge limit and the visual-token limit set the size above which an image is downscaled. On Claude Haiku 5.5 they are 2,576 pixels and 4,784 visual tokens. Code that rescales point or bounding-box coordinates has to base its math on these Claude Haiku 5.5 values. With any other limits, the coordinates can come out wrong, and no error is raised to signal it.